**Whose machines does it run on?**

The operations manager at a ferry company is drawing up an on-call rota for a new timetable agent built on Claude. Before assigning names, she needs to know who keeps the thing running.

The answer depends on which of the three Claude build paths her developers choose:

- **Messages API:** the developers run their own infrastructure, along with their own tools and an agent loop that they write.
- **Claude Agent SDK:** the SDK provides the agent loop and tool execution, and the developers operate the process in which it runs.
- **Claude Managed Agents:** Anthropic hosts the runtime, together with the agent loop and tool execution.

On the first two paths, her staff have something to run. A ferry company that wants the environment hosted for it should look at Claude Managed Agents.